**Q: I've been estimating for twenty years. If a rev 1 routing matches a rev 2 drawing once the suffix is dropped, that counts as a clean match, doesn't it?**

Not for routings. The data-consolidate skill in Anthropic's Claude for Manufacturing plugin regards that match as exactly the mistake, and it offers no automatic fix. A routing is the operation list for one revision, and a later revision may have tightened a tolerance that adds an operation. Stripping the revision suffix is the usual fix for part identifiers in Class 4, but here the skill reports a *routing revision mismatch* instead. The report says which revision the routing is for, which revision is being quoted or is current, and what the drawing's revision history says changed, where that history is available.